# Design note: tracing short-lived Agent SDK workers

**Context.** We start one container per job. Each runs a single Claude Agent SDK task and exits, and the orchestrator sometimes kills jobs that overrun. All workers export OpenTelemetry data to a collector that other services also use.

**Decision 1: turn on step-level traces.** Alongside `CLAUDE_CODE_ENABLE_TELEMETRY=1` and `OTEL_TRACES_EXPORTER=otlp`, we set `CLAUDE_CODE_ENHANCED_TELEMETRY_BETA=1`, which makes each agent-loop step an inspectable span. Because tracing is in beta and span names and attributes may change, we recheck dashboard queries on every upgrade.

**Decision 2: treat the end of a trace as possibly incomplete.** The Claude Code CLI, which the SDK runs as a child process, collects telemetry in a batch and exports on a timer. Our two exit paths behave differently:

- A worker that exits cleanly gets a flush attempt. The attempt has a short timeout, so a collector that responds slowly can still cost us spans.
- A worker killed before the CLI shuts down loses everything still in the batch buffer.

A missing final span is therefore not proof that the step never ran. We lower the metric, log and trace export intervals, since that shrinks the exposure on both paths.

**Decision 3: rename the service.** The CLI's default `service.name` is `claude-code`. On a shared collector that would mix our workers with any other agent left on the default, so each worker type gets its own `OTEL_SERVICE_NAME` plus resource attributes for filtering.

**Placement.** The variables live in the container manifest, and the CLI inherits them with no code change.